A developer on a long flight with no internet wants to change how vanished publishers are classified and check that her edit works. She assumes she'll have to wait, since the logic depends on GitHub lookups.

The test suite for the `owner-liveness-sweep` action in anthropics/claude-plugins-community, `test-sweep.sh`, is hermetic, meaning it uses no network. It places a shim for the `gh` command on the PATH and feeds it fixture GraphQL responses, so the sweep logic sees prepared answers instead of live GitHub data. She can exercise her change offline. The same suite is wired into `validate-plugins.yml` alongside the suites for the bump action, `bump-plugin-shas`, so it also runs as part of that workflow.